Marta builds a reporting dashboard for a logistics firm. Her backend holds the ID of a file kept on Anthropic's side, and she wants the actual contents so that she can show them to dispatchers. She has been guessing at URLs without luck.

The call she needs is Download File, part of the beta Files API in the Claude API. It is a GET request to `/v1/files/{file_id}/content`, where `{file_id}` is replaced by the ID of the file. The trailing `/content` segment is part of the path, so she has to keep it.

```bash
curl https://api.anthropic.com/v1/files/$FILE_ID/content \
    -H 'anthropic-version: 2026-10-21' \
    -H "Authorization: Bearer $ANTHROPIC_API_KEY"
```

Not every request succeeds: the endpoint can answer with errors such as `file_not_downloadable` (HTTP 400) or `file_expired` (HTTP 404), so her code should check the status first.